Yuki's media company reaches Claude through Google Cloud in the Anthropic managed setup. She wants a list of the organization's Workspaces from her terminal, where she already signs in with the gcloud command-line tool.

On Google Cloud (Anthropic managed), the List Workspaces call from the beta organization API is sent to `claude.googleapis.com` with a gcloud access token:

```bash
curl https://claude.googleapis.com/v1/projects/$ANTHROPIC_GOOGLE_CLOUD_PROJECT/locations/global/claudeOrganization/invoke/v1/organizations/workspaces \
    -H 'anthropic-version: 2026-10-21' \
    -H "Authorization: Bearer $(gcloud auth application-default print-access-token)"
```

The URL names her project through `ANTHROPIC_GOOGLE_CLOUD_PROJECT`, uses the location `global`, and appends the usual path `/v1/organizations/workspaces` after `claudeOrganization/invoke`. The bearer token is the output of `gcloud auth application-default print-access-token`, which the shell substitutes into the `Authorization` header when the command runs. The `anthropic-version` header is set to `2026-10-21`.